An accountant keeps pasting the same long month-end instructions into Claude, and a friend has sent her a plugin file that would handle it. She wonders whether she needs her company's IT team to install it.

Members of a Claude Team or Enterprise organization can add plugins for themselves. On her plugins page at claude.ai/customize/plugins/yours, she selects **Add** and has four routes: add a marketplace (a source of plugins) by URL, upload a file, choose **Create a plugin**, or choose **Create with Claude**. For her friend's file, uploading is the one to use.

These options are governed by the same organization setting that lets members create skills, labeled **User-created skills** or **Members can create plugins** depending on the layout. If it is off, the plugin options are missing from her **Add** menu. On Enterprise, a member with custom roles also needs the **Create skills** capability.